`ant auth logout --profile`, followed by a profile name, revokes that profile's tokens on the server and deletes its credential. In Claude Platform's `ant` CLI it matters after an admin sign-in for the Admin API, since switching back to another profile leaves the admin profile's credential on disk. Run it when the next admin session won't need that credential:

```bash
ant auth logout --profile admin
```